`OTEL_EXPORTER_OTLP_ENDPOINT` names the OpenTelemetry collector that a Claude Code cloud session exports to, but setting it doesn't guarantee the host is reachable. Claude Code sends the export through the session's network, so in an Anthropic-hosted environment delivery depends on that environment's network access level. If the chosen level doesn't allow the collector's domain, add the domain to the environment's allowlist. No server-managed setting can add domains to that allowlist.